Renaming a connector in a third-party (3P) Claude Desktop deployment can be done while users hold on to their scheduled tasks, sign-ins and choices. The administrator leaves `name` in the connector's `managedMcpServers` entry as it is and puts the new name into a separate field. That field, available since v20.24353.0 of 2027-01-05, is `displayName`.